When parsing a response about an OpenTelemetry API tracing destination on Claude Platform, the field names in your code must match exactly. To check them, look under the `api/beta/organization` path of the docs, where the reference for the telemetry destinations API is kept. Two of the response fields documented there are spelled `state` and `delivery_health`.